A language tutor has written a greeting that takes about seven seconds to say aloud, and she assumes she must pad it to ten seconds or cut it to five. With Seedance 2.0 Reference-to-Video (`seedance-2.0-r2v`), she does not have to. The QuickDesign skill in the quickdesign plugin (anthropics/claude-plugins-community) says the model accepts any integer duration from `4` to `15` seconds, plus `auto`, with no rounding to 5, 10 or 15. Its advice is to pick the tightest value that fits the segment's script, so a line that fits in seven seconds gets a seven-second clip. The tutor also needs to choose a frame shape. According to the skill, Seedance 2.0 R2V offers the aspect ratios `9:16`, `16:9`, `1:1`, `4:3`, `3:4` and `21:9`.